Helen's bot records all-day Zoom workshops for a training company. The credential that signs it in as a Zoom user lasts only an hour or two, and she worries the bot will be dropped before lunch.

It will not be dropped for that reason. The credential is a ZAK token (Zoom Access Key), whose configurable TTL, or time to live, is typically 1-2 hours. According to the bot authentication reference in the Zoom plugin from Anthropic's knowledge-work-plugins repository, Zoom checks a ZAK token's expiry at join time only. A bot that is already in the meeting stays connected even if its ZAK expires.

What matters for Helen is that the token is still valid at the moment the bot joins. Once inside, the workshop can run well past the token's lifetime.